What aims a session's tools at the egress gateway when a self-hosted Claude Managed Agents server runs one? A script in the sandbox image does it, before the worker comes up. Images that launch through `kubernetes/sandbox/worker.sh`, from the release archive, get that script called for them. In any other custom image, you write its name in front of the worker's command, as in `cma-with-egress cma-with-repositories ant beta:worker run ...`. The script responsible for the gateway is the first one in that line, `cma-with-egress`.